In the GitHub repository anthropics/claude-code-playground, the SECURITY.md file ends by pointing readers to the guidelines of Anthropic's Bug Bounty Program. The security policy does not reproduce those guidelines; it says they are on Anthropic's HackerOne program page, located at https://hackerone.com/anthropic. The same policy names HackerOne as the place where Anthropic's security program is managed.